# Audit report: environment variables in three Go deployments of Claude

**Scope.** The audit compared each deployment's environment with the Anthropic Go SDK client that its code constructs.

**Deployment A, Microsoft Foundry: finding.** The code imports `github.com/anthropics/anthropic-sdk-go/v2/foundry` and calls `foundry.NewClient(cfg)` with a `foundry.ClientConfig` that sets no fields. The environment defines `ANTHROPIC_FOUNDRY_API_KEY` only. The resource is missing. Fix it by exporting `ANTHROPIC_FOUNDRY_RESOURCE`, or move both values into code as `Resource` and `APIKey`. A team that authenticates with Microsoft Entra ID sets `AzureADTokenProvider` on the config in place of `APIKey`.

**Deployment B, Claude Platform on AWS (beta): pass.** The client comes from `anthropicaws.NewClient(ctx, cfg)`, and `ANTHROPIC_AWS_WORKSPACE_ID` is exported. Setting `WorkspaceID` on the `anthropicaws.ClientConfig` would be equally valid. The import carries the alias that avoids a name collision with `github.com/aws/aws-sdk-go-v2/aws`:

```go
import anthropicaws "github.com/anthropics/anthropic-sdk-go/v2/aws"
```

**Deployment C, Google Cloud: finding.** The manifest exports `ANTHROPIC_GOOGLE_CLOUD_WORKSPACE_ID`, yet the code calls `vertex.WithGoogleAuth(ctx, region, projectID)`. These belong to different offerings:

- Claude Models on Google Cloud (Google managed) uses `github.com/anthropics/anthropic-sdk-go/v2/vertex`, with `vertex.WithGoogleAuth(ctx, region, projectID)` or `vertex.WithCredentials(ctx, region, projectID, creds)`.
- Claude Models on Google Cloud (Anthropic managed) uses `github.com/anthropics/anthropic-sdk-go/v2/googlecloud`, whose client is in beta. It is built by `googlecloud.NewClient(ctx, cfg)` from a `googlecloud.ClientConfig`, and its workspace is given by `WorkspaceID` or by that environment variable.

The owner must state which offering is intended. If it is the Anthropic managed one, the code should switch to `googlecloud.NewClient(ctx, cfg)` and the variable stays.